Each time a new department adopts Claude Code, IT administrator Yolanda emails setup instructions for the company's in-house mods and then chases the people who skipped them. Mods are Claude Code plugins with a hooks module, a JavaScript or TypeScript file whose functions run when events happen.

When the audience is the whole organization, managed settings are the route that fits: an administrator can install the organization's mods through them. That is different from the options meant for smaller groups. A few people can be sent the plugin's directory or a `.zip` of it, and a team can use its own marketplace, such as a private repository with one directory for each plugin.

Before Yolanda rolls a mod out, `claude plugin validate` should be run on its directory. Mods need Claude Code v2.1.287 or later.